**Status messages on an MCP task**

Status messages such as `reconnecting…` appear in an MCP task's `/tasks` entry or in its closing transcript line in Claude Code. An MCP task is a tool call that a Model Context Protocol server runs as a long job, and these messages mean Claude Code can't reach that server or that task. As long as one shows in `/tasks`, the job may still be running and Claude Code continues checking. The messages that mention `300s` and the ones about server configuration remain on the entry even after contact returns.